The Medidata connector in Claude supports two key use cases. Site Ranking predicts which clinical trial sites fit a study's enrollment goals and is limited to subscribed customers of Medidata's Intelligent Trials/Study Feasibility application, whose subscription access must match their queries. Platform Help answers questions about Medidata's products from the company's Knowledge Hub documentation and is open to all Medidata platform users. Medidata plans to add more functionality to the connector regularly.